Four items need attention when a Claude API Workload Identity Federation setup handles v1.0 Microsoft Entra tokens in place of v2.0 ones. They are the registered issuer URL, the **Connect workload** wizard's **Token issuer** choice, the federation rule's `audience`, and the name of the client ID claim (`appid` rather than `azp`). The rest of the setup applies unchanged, because both token versions carry the same values in `oid`, `sub` and `tid`.